`ant beta:organization:service-accounts` is the `ant` CLI group for service accounts in the Claude Admin API, with the subcommands `create`, `list` and `archive`. It corresponds to `/v1/organizations/service_accounts` and, in Python, to `client.beta.organization.service_accounts`. These endpoints reject API keys and need an `org:admin` OAuth token sent as `authorization: Bearer`. The CLI and SDK read that token from `ANTHROPIC_AUTH_TOKEN`, but they use the API key when `ANTHROPIC_API_KEY` is also set.

```bash
ant beta:organization:service-accounts list
```